**`error_during_execution` and single-shot `query()` in the Claude Agent SDK**

`error_during_execution` is a subtype of result message that an Agent SDK query can yield. A single-shot `query()` throws in TypeScript (raises in Python) after yielding an error result like this one. A failure to start or reach the Claude Code process yields no result message at all. Handle both by checking the subtype and wrapping the loop:

```typescript
import { query } from "@anthropic-ai/claude-agent-sdk";

try {
  for await (const message of query({ prompt: "Process data", options })) {
    if (message.type === "result" && message.subtype === "error_during_execution") {
      console.error("Execution failed");
    }
  }
} catch (error) {
  console.log(`Session ended with an error: ${error}`);
}
```

`options` stands for your query options.